A team running Claude through Claude Models on Google Cloud (Anthropic managed) may look for a way to cap monthly spending in its default workspace and find none. The same is true for a team on Claude Platform on AWS. The missing feature is the workspace spend limit, which those two platforms do not offer for the default workspace.